**How can my code tell that Claude declined a request?**

*Asked by a developer new to the Claude API:* Sometimes the model won't answer. What signal do I check for that, and is the request simply lost at that point?

**Answer:** Look at the `stop_reason` field of the response. Under the Claude API's refusals and fallback feature, a declined request comes back with `stop_reason: "refusal"`. In Python, given a `response` from `client.messages.create(...)`, the check is:

```python
if response.stop_reason == "refusal":
    print("Declined by", response.model)
```

The request usually isn't lost. A different model can answer it in most cases, so sending the same request elsewhere is the normal next step. For instance, a prompt that `claude-haiku-5-5` declines may be answered by `claude-sonnet-5-5`.